`/effort` and `--effort` both set an effort level in Claude Code, and they differ in how long the choice lasts. The `/effort` command saves a level per model. The `--effort` flag sets a level for a single session only. Effort levels have names such as `high`, which is the default for Sonnet 5, and `xhigh`, which is above it.